Before the gap inventory begins, the person running a migration receives a time estimate for it, in both wall-clock and active-attention minutes, based on the counts from the dependency map. That estimate ends a short report listing the counts, the cycles found among files and among packages, and the file paths, without the full map. Downstream work waits for that person's sign-off. The Claude Code Migration Kit places this checkpoint at the end of `prompts/01-dependency-map.md`.